**Claude Opus 5.6 on cloud providers starts at 30-day retention**

Claude Opus 5.6 is a Covered Model, meaning it requires 30-day retention unless an organization qualifies to use it with zero data retention. An organization that reaches Claude through a cloud provider should ask its account team whether zero data retention is possible for the model there. Unless Anthropic has confirmed that the organization is eligible, it uses the model with 30-day retention. Amazon Bedrock offers one more route, since AWS can also confirm eligibility.